**When Claude Code can't find Git Bash on Windows**

Suppose Git for Windows is installed on a native Windows machine, yet Claude Code fails to locate Git Bash, which its Bash tool relies on. The fix is to give Claude Code the location yourself. Open `settings.json` and, inside the `env` object, put the path of the `bash.exe` file in the `CLAUDE_CODE_GIT_BASH_PATH` variable:

```json
{"env": {"CLAUDE_CODE_GIT_BASH_PATH": "C:\\Program Files\\Git\\bin\\bash.exe"}}
```